**Claude showed me a Polymarket buy with a very high Polywhaler trade score. That means the trader probably had inside information, doesn't it?**

No. Polywhaler's listing in the Claude marketplace says directly that "a high score is not evidence of insider trading." The trade score is a 0 to 100 reading of one Polymarket buy, and Polywhaler says it is about the buy, not the trader. Its own example is that a specialist can score high on a routine bet.

Polywhaler also describes the score as an algorithmic estimate from public trading activity. It is not a finding about any person, and it is not financial advice. A high number therefore shouldn't be repeated as a claim about the person behind the wallet.